**I think the author of an MCP proposal is taking it in completely the wrong direction. Can I ask to take it over?**

Not for that reason. Disagreement with the author's direction is not grounds for transferring ownership of a Model Context Protocol (MCP) Specification Enhancement Proposal (SEP). The route for a disagreement is to write a competing SEP.

Ownership may pass to a new author in two situations: the original author no longer has time for the SEP, or the original author cannot be reached. After a transfer, the original author stays on as co-author if they wish. If the SEP is not yet Final, you can also raise your objections on its pull request.